**`mime_type` and `size_bytes` in `DocumentMetadataResponse`**

`mime_type` and `size_bytes` are two fields of `DocumentMetadataResponse`, the Claude Compliance API's metadata object for a project document.

```
mime_type: "text/plain"
size_bytes: number
```

The `mime_type` field gives the MIME type of the document content and is always `"text/plain"`, since project document content is always plain text. The `size_bytes` field is a number giving the size of the content in bytes when it is encoded as UTF-8.